**What do I get for each member?**

*Question:* I'm sketching a database table to hold results from the Claude API call that lists a compliance group's members. What columns should I plan for per person?

*Answer:* Plan for four. The List Compliance Group Members endpoint, `GET /v1/compliance/groups/{group_id}/members`, returns members in its `data` array, and every object in that array has the fields `user_id`, `email`, `created_at` and `updated_at`. The first two are strings, while the two timestamps are each a string or null, so those columns should accept nulls. One member object looks like this:

```json
{
  "created_at": "2025-03-12T18:22:41.123456Z",
  "email": "jane.doe@example.com",
  "updated_at": "2025-03-14T09:05:17.456789Z",
  "user_id": "user_01WxYzAbCdEfGhJkMnPqRsTu"
}
```

The group ID is not among these four fields, so add it from your request path if the table covers several groups.